Stripe now starts about 36% of its pull requests (proposed code changes) as a prompt, according to the episode of Office Hours with Boris Cherny that features Stripe CEO Patrick Collison. For those pull requests, Claude Code does the work in an isolated dev box, meaning a separate development environment. The series is published on claude.com and hosted by Cherny, who created Claude Code at Anthropic.